**Q: I'm using Claude for Foundation Models in Swift and can't find `@Generable` or `Transcript` in the Claude API reference. Where are they explained?**

Those types are Apple's, so look in Apple's Foundation Models documentation at https://developer.apple.com/documentation/foundationmodels. It covers `LanguageModelSession`, `@Generable`, `Transcript`, `Tool` and the rest of the framework surface. The Claude API reference covers a different layer: the Messages API that the beta package uses underneath. A useful way to split your lookups is by who owns the name. Framework types such as sessions and transcripts come from Apple, the underlying requests are Messages API requests, and types such as `ClaudeLanguageModel` and `AuthMode` belong to the package, whose source is on GitHub.